**Q: I already know the definition of generative AI. Does the "Generative AI fundamentals" video on Claude Academy go any further than that?**

It does. The video, part of the AI Fluency Framework Foundations course, introduces generative AI as AI that creates new content, and then it walks through how large language models (LLMs) like Claude actually work. It explains how these systems learn through pre-training and fine-tuning, and it discusses concepts such as context windows and emergent capabilities. The video also follows the technological journey behind LLMs, from algorithmic breakthroughs like the transformer architecture to vast training datasets and powerful computing. If you know the definition but not those topics, most of the video's subject matter will be new to you.